Lena administers Claude Desktop on third-party (3P) for a publishing house through the Enterprise Admin Console. She recently turned on an option that limits what the app keeps on disk, and she left `disableEssentialTelemetry` at `false`. Now she needs to know which diagnostics still go to Anthropic.

The switch is **Keep only your organization ID and restrictions on disk**. On Claude Desktop 2.7032.0 and later, turning it on in the console also stops the app's crash reports, even though `disableEssentialTelemetry` remains `false`.

It does not silence all of essential telemetry, the category that covers crash reports, error stack traces, and performance timings. The latter two still leave the device while `disableEssentialTelemetry` is `false`. If Lena wants those stopped as well, she turns off the essential category on the console's **Telemetry & updates** page.